Yuki publishes a Claude Code plugin whose MCP server imports several npm packages. Her README tells users to find the installed folder and run the package manager by hand.

That step is usually unnecessary. When Claude Code copies a plugin into its cache, it installs the npm or Bun packages declared in the plugin's own `package.json` there, so hooks and MCP servers can load them. This happens each time it creates a version directory: on install, on update to a new version, and at session start when an enabled plugin isn't cached yet, such as on a new machine.

Yuki must ship two files in the plugin's root directory, a `package.json` and a supported lockfile (`bun.lock`, `npm-shrinkwrap.json` or `package-lock.json`). Without both, the install doesn't run. Users can't opt out, because no setting or environment variable disables the automatic install.